Replacement is the change to watch for when Claude saves to a user's task workspace, because a save can overwrite a note or a day's plan with new content. Deletion is a different matter: none of the tools deletes anything. Both points describe the connector for Taskaid, the personal task management and day planning workspace that appears in the Claude marketplace.